**Q: Fresh repo, nothing installed. What are the steps from zero to a usable Claude client object in TypeScript?**

There are three: install, import and construct. The Claude API's TypeScript SDK is the npm package `@anthropic-ai/sdk`.

```bash
npm install @anthropic-ai/sdk
```

The package's default export is the client class, so the import is written without curly braces. Construct it with no arguments:

```typescript
import Anthropic from "@anthropic-ai/sdk";

const client = new Anthropic();
```

Called this way, the client resolves its credentials from the environment: `ANTHROPIC_API_KEY`, `ANTHROPIC_AUTH_TOKEN`, or a profile created by `ant auth login`. The resulting `client` is the object you use for requests such as `client.messages.create`.